Evidence that a modernized change is correct can come from more than test suites. A change may need to survive independent adversarial reviews by Claude with no blocking issues, where every review starts in a fresh context window. A user interface change may need Claude-driven computer use to turn up no regressions, and compiled code may need a clean build with passing type checks. Scans for security and static analysis may have to report nothing new. Anthropic's guide "How to prepare for AI-driven code modernization projects" lists these as options, chosen according to the target, for the "certificate," its term for the conditions each change must satisfy.